Mobile apps, single-page apps and desktop apps are public OAuth 2.0 clients, which cannot keep a client secret, and the extension that protects them against authorization code interception is PKCE (Proof Key for Code Exchange). The OAuth skill of the partner-built Zoom plugin, found in Anthropic's knowledge-work-plugins repository, describes this extension and points to https://datatracker.ietf.org/doc/html/rfc7636 for the specification behind it, RFC 7636.